**Memo: moving the short-fiction tool onto Claude Opus 3**

To the backend group:

Our request for access to Claude Opus 3, a model that is available on request, has been approved. We want the stories that the tool generates to carry Anthropic's text watermark, the mark carried by text from supported Claude models, so one setting has to change before launch.

The current prototype passes a custom `temperature` to the Claude API. Please remove it, along with any `top_p` or `top_k`. Claude Opus 3 is among the six models on which a non-default value for any of these sampling parameters means the output might not be watermarked. The same rule covers Claude Opus 4.6, Claude Sonnet 4.6, Claude Opus 4.5, Claude Sonnet 4.5 and Claude Haiku 4.5, so switching the tool to one of those later would not lift it.

Deleting the parameter from our own calls may leave the job half done. The prototype sends requests through a framework, and frameworks and client libraries might set the three parameters on a developer's behalf. Someone should review its settings and the body of an outgoing request, and remove any of the three found there.

The writers asked whether watermarking will make the prose worse. The watermark does not alter the meaning of the text, its quality, or how readable it is.